**Q: I work in the Claude Code desktop app, not the terminal. Auto mode refused to overwrite a file I'd meant it to overwrite. Can I just reply in chat to get it going again?**

Yes. In the Claude Code desktop app, you can let Claude retry an action that auto mode blocked by naming the action and its specifics in your next message. Auto mode sends tool calls through a classifier that blocks what it judges irreversible, destructive, or aimed outside your environment, so spell out what you want done and to what, for example "overwrite `data/seed.json`".

The chat reply is an additional route. If Claude stopped with a prompt that says `Blocked by auto mode`, you can also allow the action from that prompt so Claude can retry it.